**Where do I set the `experimental-claude-tag-2026-10-21` header in my Terraform config? I can't find an argument for it.**

You don't set it anywhere. When you manage Claude Tag through the Anthropic Terraform provider, the provider sends that beta header for you.

Two things stay the same whichever tool you use. First, the Claude Tag API is in beta and is available to Claude Enterprise organizations only, so Terraform isn't a route around that limit. Second, the API's own rules carry over to Terraform: its setting values, its rate limits and its error codes all still apply to what the provider does.